Glossaries, term translations and custom instructions are the three kinds of context that steer how content gets translated, and Claude can both create and edit them from a conversation. The related tools carry names such as `generate_project_context`, `create_context_group`, `assign_context_group`, `import_context_content` and `export_context_content`. They ship with the connector for General Translation, the AI localization platform for software teams, found on the Claude marketplace.